An IT helpdesk bot escalates hard tickets from Claude Sonnet 5.5 to Claude Opus 5.5, each with its own system prompt. Escalations fail with a 400 right at the handoff. Tickets that go the opposite way fail later, when they come back.

This matches behavior observed on 2026-12-16 on the Claude API, with a different prompt or tool set per model and `prefix_mismatch_behavior` set to `"error"`. Moving from Sonnet 5.5 to Opus 5.5 gives a 400 on the switch. Going from Opus 5.5 to Sonnet 5.5 and back gives a 400 on the return. In both cases the failing item is Sonnet 5.5's `thinking` block, which fails the prefix check, the test that the conversation before it is unchanged.

Under `"drop_block"`, only the other model's blocks are dropped. The actual fix is to send both models the same `system` and `tools`.